**The `notifications/message` notification in MCP**

`notifications/message` is the JSON-RPC notification method with which a Model Context Protocol (MCP) server sends a log message. Its params are `level` (the severity), `logger` (an optional logger name) and `data` (arbitrary JSON-serializable content). It is part of MCP Logging, deprecated as of protocol version `2026-07-28`.

```json
{
  "jsonrpc": "2.0",
  "method": "notifications/message",
  "params": {
    "level": "error",
    "logger": "database",
    "data": {
      "error": "Connection failed",
      "details": {
        "host": "localhost",
        "port": 5432
      }
    }
  }
}
```